**I have several credentials on my machine. Which one does Claude Code actually pick?**

Claude Code chooses one, in this order of priority:

1. Cloud provider credentials
2. `ANTHROPIC_AUTH_TOKEN`
3. `ANTHROPIC_API_KEY`
4. Output of the `apiKeyHelper` script
5. `CLAUDE_CODE_OAUTH_TOKEN`
6. Anthropic profile and federation credentials
7. Subscription OAuth credentials from `/login`

Gateways change this. When your organization has you sign in to its LLM gateway with your company account, that sign-in takes the place of items 2 through 7. While signed in to a Claude apps gateway, model requests use its token instead of anything listed. Cloud sessions always use subscription credentials, and an `ant auth login` profile ranks sixth only when named in `ANTHROPIC_PROFILE`. Run `/status` to see the active method.